A graduate student in astronomy spends most evenings with research papers from arxiv.org and would like to view one as an actual document while working in Claude. She finds PDF Viewer, a connector listed in the Claude marketplace on claude.com. Its listing describes it as a demo interactive PDF viewer that renders PDFs, and the page offers an "Add to Claude" link that opens in a new tab.

One condition decides whether it suits her. PDF Viewer renders PDFs only from a limited set of allowed URLs, and the listing gives security as the reason. The example it names is arxiv.org, which is where her papers come from. A PDF hosted at an address outside the allowed set would not be rendered, so her classmate, who keeps lecture notes on a personal website, cannot assume the demo will display them.